**Going back to EFS after Legacy ZDR on Google Cloud**

*On Claude Models on Google Cloud (Anthropic managed). If I switch a workspace to Legacy ZDR, how do I get Enterprise Frontier Safeguards back later?*

You create a new workspace. Selecting the **Legacy ZDR** (Zero Data Retention) card on the Data retention page in the Claude Console takes the workspace off Enterprise Frontier Safeguards (EFS, in beta). On Claude Models on Google Cloud (Anthropic managed), the route back is to make a new workspace and choose the **Enterprise Frontier Safeguards** card for it.

Consider this before you use **Legacy ZDR** to get a workspace off your customer-owned bucket. The alternatives on that page are another bucket under **Sealed Safety Data storage** or the **Anthropic managed** card, which also leaves EFS.